**Q: I'm new to Claude Code. Whenever I scroll up to reread something, the view follows the new output back down. Can I stop that without missing permission prompts?**

You can. In Claude Code's fullscreen rendering, following new output to the bottom is governed by the Boolean setting `autoScrollEnabled`, which defaults to `true`. Turn it off like this:

```json
{
  "autoScrollEnabled": false
}
```

Your view then stays where you scrolled while Claude continues working, and permission prompts keep appearing below the transcript. The key is valid in any settings file: user, project, local, or managed. For a quicker route, open `/config` and change **Auto-scroll**. That row shows up when fullscreen rendering is on, and it saves the key to your user settings.